# Decision guide: will `/login` fix this Claude Code login error?

Several Claude Code errors concern the saved claude.ai login, and running `/login` is the right first move for only some of them.

| Message begins | Run `/login`? |
| :- | :- |
| `Login expired` | Yes, right away |
| `Couldn't save your login` | Yes, but unlock the keychain first on macOS |
| `Could not refresh your login because another Claude Code process is refreshing it` | After waiting and closing other processes |
| `Could not refresh your login: the disk that holds the Claude Code config directory` | No |

**`Login expired · Please run /login`.** The OAuth service refused the stored refresh token, which is the credential Claude Code uses to renew the login. Model requests halt unless another saved credential takes over, and a new sign-in resolves it.

**`Couldn't save your login`.** On macOS, unlock the login keychain before repeating `/login`. On any other platform, repeat `/login` directly.

**Another process is refreshing.** Your login wasn't rejected here. It had expired, and a second Claude Code process on the machine held the shared refresh lock or exited without releasing it, so the request was stopped unsent. Retry in a minute, then close other Claude Code windows. If the error reappears with no other Claude Code process running, use `/login`, which doesn't wait on that lock.

**Disk full.** A fresh login couldn't be saved while the disk holding the config directory, or your quota on it, is full. Free space there and resend the message, or rerun the `claude -p` command if a script hit the error.